**How teams at Anthropic delegate to Claude**

Teams at Anthropic follow three practices when working with Claude. They delegate work in bounded ways, they keep human judgment for the calls that need it, and they improve the system as Claude learns what works. The same pattern applies to ongoing work in Claude Tag, where a person sets the standard, Claude handles routine cases, and the important decisions return to the person.